Fatima, a logistics planner, built a routine that makes Claude lay out delivery schedules the way her depot likes them. She wants to pass it to the night shift planner, but the menu next to it offers no way to send it to anyone.

Her routine is a skill, a custom workflow for Claude, and skills can be shared on Team and Enterprise plans. The "Share" button appears only after an owner goes to Organization settings > Plugins & skills, clicks the "Policy" tab, and enables at least one of the sharing toggles, which include Skill sharing, "Share with organization," and "Share with groups."

A second condition applies if the organization uses custom roles: Fatima's role must also have the "Share skills with groups" capability enabled. Since she doesn't see the option, her next step is to check with her organization owner.